Last year's credential for a theater's lighting-cue workers is still active, although every worker switched to the new one yesterday. The developer wants to shut it off but never wrote down its identifier.

In self-hosted Claude Managed Agents, the admin CLI `cma-server-admin`, at the top of the release archive, can look it up. Its `list-keys` command takes the `-base-url`, `-env` and `-key-file` flags and gives the ID of the old environment key. That ID goes into `revoke-key`:

```bash
echo "$ANTHROPIC_API_KEY" | ./cma-server-admin revoke-key \
  -base-url http://127.0.0.1:8400 -env env_01595EKxaaTTGwwY3kyXdtbs \
  -key-id etok_01AbCdEfGhIjKlMnOpQrStUv -key-file -
```

Here `ANTHROPIC_API_KEY` is the server API key, and the local address needs the port-forward running. Revoke only when no worker uses the old key anymore: one that still does gets a `401` error and gives up the session it was serving.